At a furniture retailer, three internal MCP servers for inventory, returns and store rosters share one MCP tunnel in Claude Enterprise. The engineer testing the returns server gets several log lines back and has been guessing which one is his from their order.

Two fields remove the guesswork. On Docker Compose, list the recent `request completed` lines from `mcp-proxy`, the tunnel stack's proxy, within 2 minutes of the test tool call:

```bash
docker compose logs --since 2m mcp-proxy | grep "request completed"
```

The `request_host` field holds the hostname of the connector, the claude.ai entry for one MCP server. For a connector URL such as `https://docs.abc123.tunnel.anthropic.com/mcp`, he looks for `docs.abc123.tunnel.anthropic.com`. On that line, `status` holds the MCP server's response. Matching on `request_host` first keeps him from reading the inventory server's success as proof for returns.